**Several teams are about to move their classic claude.ai projects to the new projects experience. What happens to existing tags and to chats already in progress?**

An upgrade archives the classic project and creates an upgraded project with its own ID, and the upgraded project normally gets the classic project's tags. There is a date-based exception: a project upgraded on or before November 30, 2026, might need its tags added again. Check those projects, and use the upgraded project's ID when you re-add tags.

Chats and sessions that started before the upgrade stay where they were. Their usage still counts under the classic project and the classic project's tags. Project tags are in beta, with the header `ce-project-tags-2026-10-09`.